An interactive-fiction studio runs week-long stories on Claude Sonnet 5.5 and wants to shrink the history in its own code. Its first attempt swaps the opening chapters for a recap and replays the rest, and the thinking after the recap stops validating.

Sonnet 5.5 has preserved thinking: the Claude API checks every replayed `thinking` block against everything sent before it. The recommended client-side shape is simple compaction. The studio summarizes the story into one plain user message, then starts the next request with that summary and the player's new turn. No earlier turns and no earlier thinking are replayed, so nothing remains that could fail the check.

Summarizing only the last N turns and dropping the rest also qualifies as simple compaction, provided nothing older than the summary is replayed verbatim.